During a cleanup, an engineer at a newsletter platform finds an old mailing-provider token still sitting in the company's secret manager. The matching vault credential was archived weeks ago on the self-hosted Claude Managed Agents server, and that request came back as a success.

A success response doesn't prove the secret is gone. On the hosted service, archiving a vault or credential purges its secrets. A self-hosted server that stores secrets in a secret manager behaves differently: if deletion in the secret manager fails, the archive or delete request still succeeds. The evidence is in the server's log, which shows a failed removal together with the credential's ID. The engineer should look for that entry and then delete the leftover secret by hand in the secret manager. Checking the log after each archive or delete catches such leftovers early.